**Q: Brand new to the AI Governance plugin in claude-for-legal. Can I skip the setup interview and just build my profile with customize?**

You can't, because `/ai-governance-legal:customize` only adjusts a practice profile that already exists. The skill instructs Claude to begin by reading two files, the plugin config and the shared company profile one level up:

```
~/.claude/plugins/config/claude-for-legal/ai-governance-legal/CLAUDE.md
~/.claude/plugins/config/claude-for-legal/company-profile.md
```

When the plugin config is missing, or still has `[PLACEHOLDER]` values in it, Claude is told to say that setup hasn't been run and to send you to `/ai-governance-legal:cold-start-interview` first. Finish that interview, and customize then has real values to change.